Cover letters from a job-search app take a while to generate. To look lively, the front end waits for Claude's complete reply and then animates it letter by letter. Applicants still sit through the full wait before the fake typing begins.

Streaming in the Claude API replaces that animation with the real thing: the response arrives as a series of events. The developer has to know which event types exist in order to handle them and render the letter as it comes.

The reference is `https://platform.claude.com/docs/en/build-with-claude/streaming.md`. It documents the streaming event types, provides SDK streaming examples that the developer can adapt, and lists best practices for streaming. A sensible path is to begin with an SDK example, read the event types to decide what the interface shows, and review the best practices before removing the old animation code.